A second answer can't correct a first one in the Enterprise Frontier Safeguards beta. If your team writes a response file for a Safety Case (a potential policy violation under your review) and also sends a request through the Safety Cases API, only the first response counts. Settle on a single channel per case, and finish the investigation before using it. The answer closes the case and allows no edits or additions afterward, which makes the Safety Case Response final.